For a wedding venue, a freelancer built a Claude-powered responder that answers couples' first inquiries. He has also built a test for it and wonders whether it is any good, since it is only one script and a list of sample emails.

The shape of an eval (input examples, a runner and a grader) matters much less than the reaction of the person who owns the app. There are two checks. The owner looks at the inputs and says, "Yes, those are the cases I care about." The owner then looks at the grades and says, "Yes, that's measuring the right thing." So the freelancer shows the venue manager the sample emails and the scored replies. If she notices that rain-plan questions are missing, or that a reply she dislikes scored well, the inputs or the grading need work. In `/claude-api build-eval`, the matching sign-offs cover the inputs and the grading method.